**Prompt caching on Claude Haiku 4.5: where the miss begins after stripping**

Prompt caching in the Claude API reuses previously processed prompt content across requests. On a model that strips earlier thinking by default, such as Claude Haiku 4.5, a user message that isn't a tool result changes what can be reused. That message removes the earlier thinking blocks, which hold Claude's reasoning, and the cache misses from the first removed block onward. The tools and the system prompt stay cached. Claude Sonnet 4.5, Claude Opus 4.1, Claude Opus 4 and Claude Sonnet 4 behave the same way on platforms that still serve them.